At a robotics startup, engineers have administrator rights on their own laptops. Grace copied a Claude Code policy file to each machine once, and a month later she found that one copy had been rewritten.

This is a known limit of Claude Code managed settings, the settings an organization deploys to every developer's machine. They apply above user, project, local and `--settings` values, apart from a few security-sensitive exceptions where a stricter lower-level value still counts. A developer who is an administrator on the machine, however, can edit the managed source itself, including `managed-settings.json`.

Grace can have MDM tooling redeploy the profile or file on a schedule. Local admin rights are also the reason the HKLM registry on Windows and the macOS managed preferences domain exist as places to deliver the policy. She can see which source a laptop selected by running `/status` in the Claude Code CLI.